**Only two teammates will ever open it, on their own laptops. Surely a hand-rolled HTML page of my Claude eval's inputs is fine?**

A small audience doesn't remove the risk, because the danger is in the case text. Inputs taken from transcripts, tickets and logs are untrusted. Interpolating them into HTML that you wrote yourself is how a `<script>` in a support ticket ends up running in the reviewer's browser. Two surfaces are safe for this content. One is markdown. The other is the report builder in the `/claude-api build-eval` workflow, which escapes, sanitizes and sandboxes case text. If your teammates want a browser view, route the cases through the report builder and hand them its `report.html`.